The number of server tool requests is part of the usage data that the Claude Messages API reports together with cumulative token counts. A developer reading it should be ready for two cases: an object of type `ServerToolUsage`, or null. The place to look is the `server_tool_use` field on the `MessageDeltaUsage` object.